# How to Describe a Brand's Voice with the Brand Voice Plugin's Template

These steps cover the identity portions of `guideline-template.md`, the brand guidelines template in Tribe AI's Brand Voice plugin for Claude Cowork.

**1. Build the "We Are / We Are Not" table.** The template calls this table "the foundational brand identity anchor." Each row pairs a voice attribute with its counterpart, the thing to avoid. Choose attributes that hold everywhere, because the template states that voice is constant and doesn't change by channel or audience.

```markdown
| We Are | We Are Not |
|---|---|
| **[Attribute 1]** — [brief description] | **[Counter 1]** — [what to avoid] |
```

**2. Expand every "We Are" attribute.** Five fields are repeated for each one:

```markdown
#### [Attribute 1]: [Name]
- **What it means**: [detailed description]
- **How it shows up**: [specific behaviors in content]
- **What to avoid**: [the "We Are Not" counterpart, expanded]
- **Evidence**: [source quote or pattern, with citation]
- **Confidence**: [High/Medium/Low]
```

The evidence field takes a quotation or a pattern from the analyzed material together with a citation, and the confidence field takes one of three ratings.

**3. Record the Brand Personality.** Name an archetype, write a brief sketch of the brand as if it were a person, and list the core values that the voice expresses. The template's sample archetype is "The Expert Friend," which is technically deep but never condescending.

**4. Write the Executive Summary.** This overview sits above the table in the finished document and runs to 2-3 paragraphs. It should explain what sets the brand apart, state its core personality, and say how content should feel to the person reading it.